# What sets an MCP group's scope and leads

To find out what a Model Context Protocol (MCP) group may work on, who leads it, and how it operates, read its charter. A charter fixes the scope, leads, and operations of each group that turns effort into tangible results like SEPs, extensions, and code. MCP calls these charter-governed, outcome-producing groups working groups.